Repeating an archive request for the same workload identity federation rule leaves the recorded archive time unchanged. If a script sends the request twice, the second response carries the rule with the `archived_at` value from the first archive. This idempotent behavior is a property of Archive Federation Rule, the beta Claude API endpoint reached at `POST /v1/organizations/federation_rules/{federation_rule_id}/archive` with an `org:admin` OAuth access token.